**A long migration job that talks as it works**

An unattended agent on the Claude API migrates hundreds of configuration files and writes a sentence or two between its tool calls. No person reads them, so removing them looks like free time saved. On a long task, though, that text can help the model stay on track, and quality may drop without it. The change in question, an instruction against commentary between tool calls, should be tried on an eval first. Where a user does read the text, it isn't a candidate at all.